**I assumed a Tokyo event would be mostly in Japanese. Was that the case for Code w/ Claude 2026 Tokyo? My Japanese is pretty weak.**

No, the balance went the other way. The language note for Code w/ Claude 2026 Tokyo said sessions would run primarily in English, with some in Japanese, and the Japanese ones were marked on the agenda. "How to integrate Claude into your daily life" by Yuta Hayashi of Determinant, Inc. and "Code less, query more with sub-agents and data" by Kenta Yamamoto of primeNumber Inc. both carried the label "presented in Japanese." Live simultaneous interpretation was offered in both directions, English to Japanese and Japanese to English, throughout the event. Office hours were held in English.